**Several installs of one MCP tunnel (Claude Enterprise)**

A setup with several installs runs one MCP tunnel in Claude Enterprise on more than one cluster or host. Each cluster or host gets its own install of the tunnel stack, and all of them serve the same tunnel. The arrangement has two uses. It keeps the tunnel serving when one cluster or host stops, and it lets you move the tunnel by adding an install at the new location and then removing the old one.